**Q: The `mcp-server-dev` skills live in an Anthropic repository, so I assume they're in a format that only Claude Code can read. Right?**

No. The files follow the open Agent Skills format and work with any agent that implements that standard, and Claude Code is one example. Each skill in the `mcp-server-dev` plugin, a reference set of skills for building Model Context Protocol (MCP) servers, ships two things: a `SKILL.md` file and a `references/` folder. The folder holds supporting material such as auth flows, tool-design patterns, widget templates and manifest schemas, and the agent reads that material on demand.